A card in a user interface that shows a title and a subtitle for each dynamic workflow run has to handle a missing subtitle. In Claude Managed Agents (beta), a workflow may supply no descriptive text, and the `description` field of `workflow_run.created` then holds `null`. The title comes from the same event's `name` field, whose text was either written by the model or assigned by the server. A card that hides its subtitle line on `null` renders correctly in both cases.